**I've always found the cheap model not quite accurate enough and the bigger one too expensive for my volume. What did Anthropic say distillation on Bedrock would do for Claude 3 Haiku?**

Anthropic said that a distilled Claude 3 Haiku could reach Claude 3.5 Sonnet-like accuracy for specific tasks while keeping the same price and speed as Claude 3 Haiku, its most cost-effective model from the previous generation. The accuracy claim was limited to specific tasks. Distillation means transferring knowledge from a larger model to a smaller one, and for Claude 3 Haiku it became available in preview through Amazon Bedrock Model Distillation on December 3, 2024.